`metadata` names two separate things when you work with Claude API user profiles. One is a field on the user profile, and the other is an object on the Messages request. The optional `metadata.user_id` goes in the request's object, not in the user profile's field. Set it to an identifier for the individual a request comes from, in addition to the user profile ID, because a company's user profile stands for the company and not for any one person there.